# Questions and answers: where each setting goes in the Claude Agent SDK for TypeScript

**I put `CLAUDE_CODE_DISABLE_DEFERRED_TOOL_RESUME` in settings. Why does a resumed session still run the deferred call?**
Settings can't set that variable. Pass it in the `env` option. Added in version 0.3.328, it keeps `resume` and `continue` from running a tool call that a hook deferred.

**Where is `permissions.workingDirectoriesExclude` read from?**
It is read only from `--settings` and from settings that the host app sends. Version 0.3.329 added it to the `Settings` type. The working-directory read and write blocks regard the listed paths as outside.

**Can my host set `allowManagedModsOnly`?**
Yes. Version 0.3.328 added support for this policy plugin option in host-supplied `managedSettings`. An administrator's managed settings still take priority.

**How do I keep an action from proceeding when its MCP hook call fails?**
Set `onFailure: "block"` on the `mcp_tool` hook. The field joined the `Settings` type in 0.3.328, and that value blocks the guarded action when the call fails.

**Where do I keep the 1M auto-compact window?**
Set `autoCompactWindow` for the model under `modelSettings`. Version 0.3.334 moved the per-model default to near 400K on most current 1M models. The change was rolling out at that release and was already on with third-party providers.

**How does `mcpServers` reach Claude Code?**
The `mcpServersDelivery` option decides. Its default became `'initialize'` in 0.3.333, a breaking change that sends the servers in the initialize request and not on the command line. An app that starts its own Claude Code older than 2.1.326 with stdio, HTTP or SSE servers must update it or choose `'argv'`.